**Looking for a `Workflow` tool in Managed Agents**

A developer familiar with Claude Code might expect to give an API-built agent phased, multi-agent background runs by adding a `Workflow` tool. That tool is part of Claude Code's dynamic workflows, a different feature with the same name. In Claude Managed Agents (beta), the capability is configured on the agent through the top-level `multiagent` field rather than a `tools[]` entry:

```python
multiagent = {"type": "multiagent_20261001", "workflows": {"type": "enabled"}}
```

Sessions for that agent should be given a budget.